**How Champion Kit commands handle `repo-scout` reports**

A Champion Kit command in Claude Code applies three rules to any report it gets from `repo-scout`, the plugin's read-only helper agent. If any value in the report isn't in a safe form, the command drops the whole report. It never runs the reported values as commands. And it shows the user each finding to confirm before that finding is used.